Viktor, a backend developer at an insurer, protects his configuration endpoint like any standard API: it checks both who a token is meant for and which permission it grants. Requests from Claude in Excel fail the second check.

The Claude Office add-in sends an ID token by default, and that token has no `scp` claim. Setting `entra_scope=api://<your-app-guid>/<scope>` in the manifest makes the add-in request an access token for that scope instead. The Bearer it sends then carries `aud` equal to the API's App ID URI and `scp` equal to the granted scope. This suits an OAuth2 protected resource that validates `aud` and `scp`, or an RFC 8693 token-exchange service. `/.default`, which requests all consented scopes, also works. The key requires `graph_client_id`:

```bash
node "${CLAUDE_PLUGIN_ROOT}/scripts/build-manifest.mjs" office manifest.xml \
  <provider keys> entra_sso=1 graph_client_id=<your-app-guid> \
  entra_scope=api://<your-app-guid>/access_as_user
```